**What an explicit system-prefix breakpoint guarantees**

An explicit system-prefix breakpoint is a `cache_control` marker on the last block of the system content that an agent never changes. On the Claude API it gives that costly shared material a guaranteed place to be read from cache. Prompt caching matches prefixes, and a request renders as `tools`, then `system`, then `messages`. The marker therefore sits ahead of the conversation, and nothing that happens afterward in `messages` removes the read point.

```json
"system": [
  {"type": "text", "text": "<static agent prompt>", "cache_control": {"type": "ephemeral"}}
]
```